A team building a bug-fixing bot for an online bookstore's codebase runs Claude Sonnet 5.5 and wants more tickets closed without human help. They wonder what moving up to Claude Opus 5.5 would buy.

Anthropic measured both models on its 478-problem subset of SWE-bench Pro, a coding benchmark. With each model at its default effort (the setting that trades cost for intelligence on a request), Claude Opus 5.5 at `medium` solved about 5 percentage points more tasks than Claude Sonnet 5.5 at `high`. It cost about twice as much and did slightly more work per task.

The team should run both models at their defaults on a sample of real tickets and compare cost per completed task rather than price per token. Then they can judge whether the extra solved tickets justify the higher spend on their own workload.